**Two different stopping points in a preview reader**

A client rendering live text from a Claude Managed Agents (beta) session has to decide when an unfinished preview is dead and when reading is done. A preview can be orphaned because an errored or interrupted turn might never deliver its buffered `agent.message`. The cue to discard such leftovers is `span.model_request_end`, after which no deltas follow. The cue for exiting the session-level read loop is `session.status_idle`. In Python:

```python
for event in stream:
    if event.type == "span.model_request_end":
        previews.clear()
    elif event.type == "session.status_idle":
        break
```